`office_agents` values of `product_surface`, the Compliance API's product identifier, mark add-in sessions that Claude Enterprise organizations retrieve from the local session endpoints. Claude for Microsoft 365, in the desktop or web apps, uses `office_agents/excel`, `office_agents/powerpoint`, `office_agents/word`, or `office_agents/outlook`. The Claude add-ins for Google apps, whose coverage is in beta, use `office_agents/google_docs`, `office_agents/google_sheets`, or `office_agents/google_slides`. When the value is just `office_agents`, it doesn't identify the app, and the session may come from either group.